# Three Shell Helpers for Managed Agents Spend Caps

A small script can cover everything that Claude Managed Agents (beta `managed-agents-2026-04-01`) lets you do with a session budget, the hard, list-priced, USD-only spend cap on a session. All three operations use the POST method.

```bash
HEADERS=(
  -H "Content-Type: application/json"
  -H "x-api-key: $ANTHROPIC_API_KEY"
  -H "anthropic-version: 2026-10-21"
  -H "anthropic-beta: managed-agents-2026-04-01"
)

start_capped() {
  curl -X POST https://api.anthropic.com/v1/sessions "${HEADERS[@]}" \
    -d '{"agent": {"type": "agent", "id": "agent_abc123"}, "environment_id": "env_abc123", "async_tools": {"type": "enabled"}, "budget": {"type": "limit", "max_list_cost": {"amount": "2500", "currency": "USD"}}}'
}

set_cap_40() {
  curl -X POST https://api.anthropic.com/v1/sessions/$SESSION_ID "${HEADERS[@]}" \
    -d '{ "budget": { "type": "limit", "max_list_cost": { "amount": "4000", "currency": "USD" } } }'
}

drop_cap() {
  curl -X POST https://api.anthropic.com/v1/sessions/$SESSION_ID "${HEADERS[@]}" \
    -d '{ "budget": null }'
}
```

`start_capped` opens a session against an agent that already exists, identified by `type` and `id` with no `version`. Its cap is 2500 cents, or $25.00. Creation is the only moment at which a budget can be added, so the script has no "add a cap later" helper: a session that started without `budget` cannot receive one.

`set_cap_40` targets the individual session's URL. Call it when work has paused at `budget_reached`, the stop that occurs at the cap. An accepted update lets the paused work continue. The new figure, 4000 cents or $40.00, has to exceed the list cost that the session has already consumed.

`drop_cap` uses the same URL with a null budget. Its effect is permanent, because a session whose budget was removed can never get one back. When the goal is only more headroom, raise the cap instead.